`strict: true` makes tool arguments schema-valid, and it is part of the replacement for forced tool use on Claude Fable 5.2/5.1, Claude Mythos 5.2/5.1, Claude Opus 5.6/5.5 and Claude Sonnet 5.6/5.5. Those models return a 400 for `tool_choice` types `any` and `tool`. In their place, send the setting below, tell the model in the prompt to use the tool, and add `strict: true` if the arguments must match the schema. Structured outputs are the other available replacement.

```json
{"tool_choice": {"type": "auto"}}
```